**Telling the model how long MCP tool state lasts**

A language model about to create a shopping basket through a Model Context Protocol (MCP) server needs some way to see how long the server will keep it. The handle, the string identifying that basket in later calls, lives on beyond any one connection. Non-normative advice in MCP version 2026-07-28 therefore has the server spell out its retention policy, for instance "baskets expire after 24 hours of inactivity", in a place the model reads: the creation tool's description.